Confirming that Claude Code can see the Medidata connector means looking for it under the claude.ai part of a list. When the connector is missing from view, the option "Show unused connectors", located at the end of that part, is the one to select. The list comes from running `/mcp`. This check follows connecting Medidata in Claude, signing in to Claude Code with the same Claude account, and restarting Claude Code.